If an hourly scheduled deployment in Claude Managed Agents (beta) hits a rate limit at the moment it fires, that attempt gets no retry, and the next scheduled try comes with the following hourly occurrence. This differs from rate limits met by API calls within a running session, which the session handles on its own. The rate-limited trigger leaves an audit trail right away: a deployment run record whose `error.type` is `session_rate_limited_error`.